`custom_connection`, the Claude connector authentication type that asks customers to enter their own OAuth client, leaves two things in place if the developer later stops asking for credentials. Connections already made with user-entered credentials go on using them. An organization also keeps the credentials form until no one in that organization still has the connector.